**We script everything with the Admin API. I assume there's an endpoint that returns the setup file for our Enterprise Frontier Safeguards S3 bucket?**

That part happens outside the API. The Admin API can register, check, and attach an Amazon S3 bucket for customer-owned storage in Enterprise Frontier Safeguards (beta), but the setup file and its commands come from the Claude Console, which fills in your values. An Organization Admin does the following:

1. Open the Data retention page at `https://platform.claude.com/data-controls/retention`.
2. Select **Organization** at the top.
3. Click **Finish setup** beside the bucket you registered.
4. Stop at **Create in AWS**.

Running that exact file isn't mandatory. You may create the same AWS resources by another method, provided they match what the file defines.